**Q: What's a compact `pathlib` recipe for keeping a Claude tool's writes inside the working directory?**

Resolve the root once, resolve each requested path against it, and test containment. The `path` that Claude supplies is untrusted, and resolving it exposes `..`, absolute paths and symlinks that escape. In a manual tool loop with the Anthropic Python SDK, an escape is answered with an error `tool_result`. An accepted call runs with the resolved path, not the original string (`run_tool` is your own dispatcher):

```python
from pathlib import Path

ROOT = Path.cwd().resolve()

for block in tool_uses:  # tool_use blocks from response.content
    args = block.input   # types already validated
    target = (ROOT / args["path"]).resolve()
    if not target.is_relative_to(ROOT):
        tool_results.append({"type": "tool_result", "tool_use_id": block.id, "is_error": True,
                             "content": "path escapes the project root"})
        continue
    tool_results.append({"type": "tool_result", "tool_use_id": block.id,
                         "content": run_tool(block.name, {**args, "path": str(target)})})
```